A hobbyist developer on Claude Max is building a recipe-sorting script with the Claude API. He knows that his plan comes with credit for API use each month and has been tracking it in a spreadsheet, unsure how much he has or when it lapses. He also worries that heavy testing could end up billed to his subscription.

These are monthly API credits, offered for Claude Max, Ultra, and Team plans, and the place to see them is the Claude Console. In the Console organization linked to his plan, he opens Settings > Billing, where all credits appear with their amount and expiry date. That page is in the Console, which is different from the Settings > Billing page where he manages his Claude subscription card.

As for his worry, usage is never charged to his Claude plan.